**After the retries run out**

Ingrid's data-cleaning job on Claude Managed Agents (beta in the Claude API) failed mid-turn. She had sent two follow-up messages just before, and wonders whether to create a new session and resend everything.

The `session.error` event shows `retry_status` type `exhausted`. That means the turn is dead, not the session: the session returns to idle and she may send a new prompt. User messages the agent has not yet read stay queued for a later turn, so unread follow-ups don't need resending.

There is an exception. If the session has `async_tools` enabled, it can stay `running` with no time limit, so code that waits for idle may wait forever. She can send a new prompt before it goes idle, but doing so can end open tool calls. The session can also go idle with `requires_action` if a tool call still waits on her client.